**Writing only if nothing has changed since the read**

A Claude Code mod (extension code in a plugin) can make a change conditional on the version it saw earlier, a pattern called compare-and-set. With a `$.store` key, it reads the key's version first, and a later `set` or `delete` takes effect only if that version still holds. With a file, the `version` comes from `$.fs.stat` and is used by `$.fs.write` or `$.fs.remove`. The option carrying it is `ifVersion`, added November 30, 2026 in version 2.1.333.